**Q: Our service account's token has `flagged_messages:read`, so permissions should be covered. Why does the Safety Cases API on Claude Platform still answer 403 when it reads a flagged message?**

The scope is only one requirement. On Claude Platform, work through this list for a 403 on a message read:

1. The request sends an access token for flagged messages.
2. That token has the `flagged_messages:read` scope.
3. The user or service account behind the token has the admin role.
4. `ANTHROPIC_API_KEY` and `ANTHROPIC_AUTH_TOKEN` don't hold other credentials. If they do, unset them.
5. If your organization has an IP allowlist, the request comes from an address on it.

```bash
unset ANTHROPIC_API_KEY ANTHROPIC_AUTH_TOKEN
```

Since you have the scope, look next at the service account's role.